A polished spreadsheet, with custom fonts, a chosen color palette, priorities marked by color, clean section headers and a tight visual hierarchy, comes from naming those elements in the request. One kitchen renovation prompt, for instance, asks for Garamond headers and Inter body text. Stating that design counts as much as function is needed with Claude, since a bare "Create a spreadsheet" might return only basic formatting.